**Turning on the beta changes how a pause is continued**

A team has working code that continues paused server-tool turns by sending the assistant content back to the Claude Messages API. They enable a beta that lets one turn span several requests, and the continuation request now returns a 400 error. That beta is Resumable Messages, and a continuation that enables it without a token can fail this way. With the feature on, a `pause_turn` response is continued with its resumption token.